Removing content from a large Claude project can change how Claude processes it. Suppose a user on a Pro, Max, Ultra, Team, or Enterprise plan deletes enough files that the project's knowledge fits under the context window threshold again. Claude can then return the project to context-based processing on its own, leaving behind the search-based mode it had been using, which is retrieval augmented generation (RAG) for projects.